Agent Skills and the Skills API are two related parts of Claude Platform. A skill is a folder that uses the `SKILL.md` format and has a defined loading behavior. The Skills API lives at this path:

```
/v1/skills
```

An integration that is on `skills-2025-10-02` has migration steps to follow.